On launch morning, a wedding-speech generator starts getting 429 errors marked `ramp_limit_exceeded`. Its workers all pause briefly, return at full volume, and fail again in a loop.

That code, found in `error.details.error_code` on the Claude Messages API, signals a ramp limit: a cap on how fast the organization's token usage on a model can grow. Recovery has three parts:

1. Wait at least the number of seconds in the `retry-after` header before retrying.
2. Hold traffic at a level where requests succeed.
3. Increase it by at most one step per minute.

The step is the amount allowed above the recent per-minute peak. It varies by model and can change, and the error message usually states it. The limit rises as successful usage grows, up to the rate limit.